Wei supervises customer support for an online retailer and wants a dashboard fed from Zoom's contact center product. Her developer asks how often it can refresh without being blocked, and whether moving from Pro to Business+ would help.

The Zoom Plugin, a partner-built Claude plugin in Anthropic's knowledge-work-plugins repository, has a rate-limits reference that covers the Zoom Contact Center API. Each endpoint falls into a category with its own limit. Light endpoints allow 20/sec on Pro or 40/sec on Business+. Medium endpoints allow 10/sec on Pro or 20/sec on Business+. Heavy endpoints allow 5/sec with 15,000/day on Pro, or 10/sec with 30,000/day on Business+.

The Heavy daily limit is shared with Resource-Intensive APIs, so calls of both kinds count against it. By these figures, Business+ doubles every listed limit, and the developer should set the refresh pace from the category of each endpoint that the dashboard calls.